While building a marketing analytics dashboard on the Claude API, Lena finds a useful server among the examples that Anthropic lists for its MCP connector, the API for connecting Claude to remote MCP servers. She drafts a note to her manager calling it "an Anthropic-approved integration."

That wording is wrong. The example remote MCP servers are third-party services designed to work with the Claude API. Anthropic does not own them, does not operate them, and does not endorse them. A remote MCP server is deployed by a company to give remote access to services and tools through the MCP protocol, and appearing in the example list does not make it an Anthropic product.

Lena should describe it as a third-party service and evaluate it as one. That means reviewing the server's security practices and terms, and connecting only if she trusts it.